Intellectual property work in Claude, including invention disclosure screening, open-source compliance, DMCA takedowns, cease-and-desist letters both sent and received, trademark clearance and freedom-to-operate triage, is packaged in Anthropic's IP Legal plugin. A team that needs a first draft of an AI policy, a review of a vendor's AI terms, an impact assessment, or AI use cases sorted against its governance tiers would turn to a separate Anthropic plugin, AI Governance Legal.